The compartment ID is one of two different identifiers for an Anthropic workspace, and it is the one meant for encryption. Anthropic assigns it to each workspace in the form of a UUID. With customer-managed encryption keys (CMEK), an AWS KMS key policy that names workspaces does so by compartment ID. The other identifier, the workspace ID that starts with `wrkspc_`, is a separate value and must not be confused with it.